An agricultural software firm wants an agent that works through a season's irrigation plan across many steps, and needs a model, a price, and confirmation that its cloud is covered.

Claude Fable 5.2 (`claude-fable-5-2`) launched on November 9, 2026 for demanding reasoning and long-horizon agentic work. It cost $8 USD per MTok (million tokens) of input and $40 USD per MTok of output, so a run with 3 MTok in and 0.5 MTok out came to $44. It was offered on the Claude API, Amazon Bedrock (`bedrock-runtime`), Claude Platform on AWS, Claude Models on Google Cloud (Anthropic managed), Claude Models on Google Cloud (Google managed), and Claude in Microsoft Foundry. The model required 30-day data retention and wasn't available under zero data retention unless expressly authorized by Anthropic.